To have Claude respond to chat messages while you are not at the keyboard, Claude Code can take messages from iMessage, Telegram, or Discord and forward them into a session. A message sent on Discord, for example, is passed into the session, where Claude reacts to it during your absence. The Claude Code feature that does this forwarding is called Channels.